The "credential test" is a rule in the launch-your-agent skill's founder interview for Claude Managed Agents. If a key or token isn't available right now, v0, the first version of the agent, does without it. It substitutes public web content or pasted samples, or it mocks the connector using the outbox or custom-tool pattern, with endpoint schemas from `mock-connectors.md`. Mocking means the agent's behaviour is already shaped for the real service. The credentialed version, which uses a vault, is swapped in later.